# How to recover a Claude Code reply that stopped at the output token maximum

Each request that Claude Code sends allows a largest number of output tokens. A reply that reaches this number is cut off, and one of two messages follows.

```text
API Error: Claude's response exceeded the ... output token maximum. To configure this behavior, set the CLAUDE_CODE_MAX_OUTPUT_TOKENS environment variable.
API Error: Claude's response exceeded the 64000 output token maximum for a request sent without streaming. The CLAUDE_CODE_MAX_OUTPUT_TOKENS environment variable cannot raise this limit.
```

**Step 1: Get the remainder.** Whatever Claude wrote before the cutoff is still part of the conversation. In an interactive session, type `continue` to request the rest.

**Step 2: Identify the form.** The first message means the limit is adjustable through the `CLAUDE_CODE_MAX_OUTPUT_TOKENS` environment variable, although the value of that variable is itself capped. The second means that a streaming request failed and Claude Code sent it again without streaming. Such a retry limits the reply to 64,000 output tokens, and the environment variable has no power to lift that ceiling.

**Step 3: Shrink the next reply.** Ask for the output in parts, for example a single file or a single section each time. Smaller replies stay under the limit in either case.

On versions before v2.1.299, the non-streaming cutoff was silent: the turn ended with no message, and the truncated reply looked finished.